**Checklist, please: what has to be in place before my first Admin API call to tag a claude.ai project?**

Four things are required for Claude Enterprise project tags, which are in beta:

- Access to project tags.
- At least one tag key, meaning a reporting category such as `cost_code`, created by an organization owner in claude.ai.
- An Enterprise Admin API key from your primary owner, with `read:project_tags` for `GET` and `write:project_tags` for `POST`. Include `read:analytics` if project IDs will come from the Analytics API, since scopes can't be added later.
- The beta header value `ce-project-tags-2026-10-09` on every request to the project tag endpoints.

The SDK and the `ant` CLI send that header for you. If you use either one, install its latest version.